**Reading 'global,us' and 'unrestricted' in compliance activities**

A string like 'global,us' in the Compliance API activity feed is a comma-separated list of geo codes held in one string, and the literal 'unrestricted' can appear in its place. Either form is a value of the `allowed_inference_geos` setting, whereas the `default_inference_geo` setting is always expressed as one geo code. Both settings report their values through `previous_value` and `current_value` in the `updates` array of the `org_data_residency_updated` activity, returned by `GET /v1/compliance/activities`.

```json
{ "type": "default_inference_geo", "previous_value": "us", "current_value": "global" }
```